The reverse proxy in front of a library-catalog vendor's servers drops any incoming header that isn't on an approved list. Anthropic's alerts now reach the application, but the code has nothing to prove who sent them.

Those alerts are organization webhook deliveries (beta, Claude API), and they conform to the Standard Webhooks specification. The proxy has to let three headers through, because every delivery carries them: `webhook-id`, `webhook-timestamp`, and `webhook-signature`. With the headers intact, any Standard Webhooks library can verify the signature using the endpoint's signing secret. That secret starts with `whsec_` and appears only in the responses that create the endpoint or replace the secret. The application should act on an event only after verification succeeds.